A Java application built on Claude Managed Agents sometimes needs to see which environments exist, and sometimes needs a single environment whose ID (a value starting with `env_`) it already holds. The Anthropic Java SDK covers each case with its own beta method. Enumerating environments is the job of `list()`, while looking up one by ID is the job of `retrieve`.

```java
// one known environment
var env = client.beta().environments().retrieve(environment.id());

// the list of environments
var environments = client.beta().environments().list();
```